**`BetaAbstractComputerToolset20260801` doesn't translate points**

`BetaAbstractComputerToolset20260801`, the beta computer use class in Anthropic's Python and TypeScript SDKs, delivers points to your tool methods exactly as they arrived from Claude. It applies no scaling. With a supported model such as `claude-opus-5-6`, each of those points is a pixel position in the screenshots your driver returns. The rule covers every `coordinate`, every `start_coordinate`, and both corners of the `region` in a `zoom` call. A driver (your subclass, which operates the desktop) therefore reads these numbers against its screenshot, whatever the real display measures.